**`annotations.title` on an MCP `Tool`**

`annotations.title` is the exception to the usual display rule in the Model Context Protocol (MCP) 2026-07-28 schema. That rule says that an object lacking the human-readable `title` field should be displayed by its `name`, the identifier intended for programmatic use. For the `Tool` type, `annotations.title` should be given precedence over `name` whenever it is present. The exception is stated for `Tool` only, so a `Resource` without a `title` is still shown by its `name`.